# Troubleshooting document question answering with Claude

These entries cover applications that ask Claude about long documents such as financial reports. Retrieval Augmented Generation (RAG) means splitting a document into smaller chunks and including only the relevant ones in each prompt.

## Symptom: requests are slow and expensive, and answers are weak

**Check:** whether the application places the entire document in every prompt.

**Explanation:** Very long prompts make Claude less effective. They also cost more and need more processing time, even when the text fits within Claude's limit.

**Remedy:** Consider RAG, so that each prompt contains only the sections that bear on the question.

## Symptom: a RAG answer lists a company's risks but ignores its plans for them

**Check:** which chunks were actually placed in the prompt.

**Explanation:** The chunks that get included do not always carry the full context Claude needs. If the prompt held only the report's "Risk Factors" section, it omitted "Strategy Outlook", the part that addresses how the company plans to deal with those risks.

**Where to look:** RAG has three key components, and each one influences what reaches Claude.

1. *Document preprocessing and chunking.* See how the report was divided and which chunk holds the missing material.
2. *The search mechanism that finds relevant chunks.* See whether it returned "Strategy Outlook" for this question.
3. *Intelligent selection of chunks for the prompt.* See whether the chunk was found and then left out.

Working through the components in that order shows at which stage the context was lost.